**Q: I'm the admin for our developer machines. Where do I physically put Claude Code skills so the entire organization has them, whatever repo people are in?**

Use managed settings, the mechanism administrators have for deploying Claude Code skills organization-wide. Each skill goes in `.claude/skills/` inside the managed settings directory, and it needs to be there on each machine. On Linux, for example, the location is:

```
/etc/claude-code/.claude/skills/
```

Be aware of the precedence this gives them. Skills deployed this way are enterprise skills, which take the highest priority and override any personal or project skill with the same name.